**Stopping Claude from starting separate sessions for a task**

While working in Code, the Claude Code interface embedded in Claude Desktop on third-party (3P), Claude can start a separate session for a task. Administrators who don't want that can remove a pair of tools from the configuration that they deploy:

```text
mcp__ccd_session__start_session
mcp__ccd_session__hand_off_to_session
```

Both names go into the `disabledBuiltinTools` key. The sessions that this blocks are called nested sessions.